Rebuilding the expected format of a comps table, a discounted cash flow (DCF) model, or an earnings update takes time away from the analysis itself. Anthropic offers a set of six tools that hold that structure so an analyst can concentrate on judgment: earnings analysis, due diligence data pack creation, strip profile/business overview creation, initiating coverage research, DCF modeling, and comps analysis with public/private peers. Together they are the Claude for Financial Services Skills, a research preview offered exclusively to Claude for Financial Services users who join its waitlist.